Diego keeps his finished plugin in a folder on his laptop and has been passing it to friends as a zip file. Now he wants it listed where other people can find it, and he wonders where the files have to live.

Anthropic's directory reads plugins from repositories on github.com. A plugin, the folder that packages skills, MCP connectors, commands, and agents, therefore has to be pushed to a GitHub repository. Diego creates an empty repository on github.com for the plugin, then commits the folder's files and pushes them there.

Visibility is the other condition. The repository must be public before the listing goes live, so if Diego's repository is private, he has to make it public by then. With the plugin validated and pushed to a public repository, he can submit it at claude.ai/directory/manage.